Copying a domain list from one Claude API web tool to the other can leave entries that match nothing. An entry like `example.com/blog` is useful to web search, where it catches `example.com/blog/post-1` and whatever else comes after that path. Web fetch compares only the domain, and a path in an entry means no fetched URL will ever match it. For web fetch, then, `allowed_domains` and `blocked_domains` entries need to be plain domains such as `example.com`.